The `max_tokens` parameter limits the length of a single Claude API response. On current models (Claude Opus 5.5, Claude Sonnet 5.5, Claude Fable 5.1 and Claude Haiku 5.5) it accepts much larger values, up to 128K output tokens. One request is therefore usually enough for a long response, without any technique for continuing across requests. "Usually" leaves room for exceptions: a response on a current model can still be cut off, and in that case it is continued with a new user turn.